**Do you need to parse Claude's tool calls yourself?**

Only if you want custom control over tool execution. In that case your code inspects the `tool_use` blocks in a Claude API response, runs each requested tool, and builds the `tool_result` blocks that carry outputs and errors back. An application with no such requirement can skip that plumbing, since the SDK already offers a component that executes the calls and sends the results automatically. That component is the tool runner.